**I've shipped plenty of integrations but never one for Zoom. Which trouble spots does the Zoom plugin's plan-zoom-integration skill want Claude to raise up front?**

Five are named. The plan-zoom-integration skill, which belongs to the partner-built Zoom plugin in Anthropic's knowledge-work-plugins repository, instructs Claude to "Call out hard risks early" and lists them as OAuth setup, webhook verification, SDK environment limits, marketplace review, or MCP client constraints. This is the fifth of the skill's six workflow steps, coming after the build is broken into phases and before the closing deliverable. Risks then appear in the plan's output alongside open questions and the immediate next action.